**Claude Agent SDK transcripts and cross-host sessions**

Claude Agent SDK session transcripts, the JSONL files that record each conversation, live on the local disk under `~/.claude/projects/`. The session management functions, such as `list_sessions()` and `get_session_messages()` in Python, operate on those local files. Sharing sessions across machines therefore takes extra work by the application, in one of two forms. It can sync the transcript files between hosts, or it can index session IDs and messages into its own store.